**My Claude Code session says it's in "auto mode". Is that just a friendlier name for skipping all permissions?**

No. Auto mode is the middle setting between two extremes: Manual mode, where you approve most edits and commands, and `bypassPermissions`, which skips most prompts and safety checks. In auto mode Claude doesn't pause for routine approvals, but a classifier model examines actions in a fixed order before they run. Interactive terminal and VS Code sessions start this way.

The sandbox, an OS-level limit on filesystem and network access that you turn on with `/sandbox`, keeps confining the shell commands it wraps while auto mode is active. Because the classifier is a model making judgment calls, it can be wrong, so put your "never" rules in deny rules or hooks.